After shipping a change to a Claude application, a team wants to know whether it helped. The same team may want alerts, exact token counts that go beyond tallying each response, and a basis for tuning particular prompts or prompt caching so that its allocated rate limit capacity is used efficiently. An organization's historical usage data serves all of these needs. Claude Console organizations can get it from the legacy Usage and Cost API.